Keeping tool-specific knowledge close to the tool is the benefit of placing usage hints and prompts for common tasks alongside the tools Claude connects to. Anthropic attaches a condition in "Extending Claude's capabilities with skills and MCP servers" (December 2025): instructions of this kind "should be kept generic by design." Guidance for a particular process belongs in a skill instead. The component that may hold those generic hints and prompts is the Model Context Protocol (MCP) server.